# Reference card: identifiers found in Compliance API session data

These values and tags appear in the session responses that the Compliance API returns to Claude Enterprise organizations. `product_surface` is the session field that identifies the product.

**`claude_in_chrome`**: a local session from the Claude in Chrome browser extension, run on the user's machine in the classic side panel or from a scheduled shortcut, which is a saved prompt that runs on a schedule. The local session endpoints return it.

**`cowork_remote`**: a Cowork session in the cloud, from the remote session endpoints. Claude in Chrome side panel conversations that ran in the cloud carry this value. The extension's third kind of conversation, a chat in the unified Claude experience, comes from the chat endpoints. One organization can have more than one kind, so an export covers all three.

**`claude_duet`**: a Claude Duet session, returned in beta by the remote session endpoints. Among the content missing from its transcript are Claude's side of voice calls, memory, internal tools, many other tools' inputs and results, helpline and election information banners, and Claude's earlier turns when the session was moved from another product.

**`<system-note>`**: a tag inside a `text` block, used in Claude Tag and the new projects experience around some Anthropic-added text. It holds a note for Claude, such as what changed in the session or how to handle the message.

**`<session-context nonce="...">`**: the other such tag in those two products, holding session instructions and context, such as a project's memory and instructions. It usually begins the first `user` message, may fill that message completely, and repeats its `nonce` attribute in the closing tag.